A spreadsheet add-on that fills cells with Claude's answers has a home-made throttle: one counter that adds up all tokens sent and received in the last minute and pauses at a fixed ceiling. It was written in the summer of 2024.

That single counter models a limit that was replaced. On November 20, 2024, Anthropic updated the rate limits for the Messages API, removing the tokens per minute limit and introducing two in its place: input tokens per minute and output tokens per minute.

The throttle should follow the same split, with one counter for the tokens sent to Claude and another for the tokens Claude generates, each compared with its own limit. A sheet of long source cells presses on the input limit, while a sheet asking for long written answers presses on the output limit.